For grades 9–12, Anthropic's `k12-lesson-plan-creation` skill (repository anthropics/k12-teacher-skills) has social studies background knowledge delivered through complex texts, with students expected to take notes and synthesize. It calls for challenging primary and secondary sources, which students source, contextualize and corroborate independently. The analysis questions push toward constructing an argument and acknowledging counterevidence. Discipline-specific and college-level vocabulary is either assumed or quickly reviewed.